Microsoft Foundry (hosted on Anthropic) offers threshold compaction, the automatic summarizing of older context at a token trigger, as a Messages API beta. It covers Claude Fable 5.2, Claude Mythos 5.2, Claude Fable 5.1, Claude Mythos 5.1, Claude Fable 5, Claude Mythos 5, Claude Opus 5.6, Claude Opus 5.5, Claude Opus 5, Claude Opus 4.8, Claude Opus 4.7, Claude Opus 4.6, Claude Sonnet 5.6, Claude Sonnet 5.5, Claude Sonnet 5, Claude Sonnet 4.6 and Claude Haiku 5.5. Claude Models on Google Cloud (Google managed) has an identical list.